Helen heads finance operations at a private equity firm. Before trying an agent for the monthly close, she has two questions: how many separate pieces she must install, and whether it will follow her firm's house conventions from the first day.

In Claude for Financial Services (anthropics/financial-services on GitHub), each agent is named for the workflow it runs, so she can find the Month-End Closer by its job. The answer to her first question is one piece. Every agent plugin is self-contained: it bundles the skills it uses, so installing the agent is all that is needed.

On her second question, the README calls the agents "starting points." It advises installing the ones that match the work, then tuning the prompts, skills and connectors to how the firm does it. Helen should plan for that tuning step after installation.